`output-300k-2026-03-24` is a beta header that raises the `max_tokens` cap to 300k on the Message Batches API. The change was released on March 30, 2026 for Claude Opus 4.6 and Claude Sonnet 4.6. With the header included, those two models can generate longer single-turn outputs in a batch, which is useful for long-form content, structured data, and large code generation tasks.